**Claude Cowork for engineering performance reviews**

Claude Cowork can draft performance reviews for the engineers who report to a manager. It produces one review draft per report, and each draft is grounded in linked evidence of that person's work. Cowork writes against the manager's own career framework, which it reads from a working folder of files that the manager supplies. The finished drafts are written back to the same folder for the manager to review.